**The compaction summary is plain text, so I tidied the wording before sending it back. Now I get 400s. Why?**

The block is signed and has to return untouched. On-demand compaction on the Claude API (beta `compact-2026-09-04`) gives you a `compaction` block with readable `content` and a `signature`. Altering either one leads to a 400 with `compaction_signature_invalid` or `compaction_content_mismatch`.

Extra fields fail too. Adding something like `citations: null` produces a validation error such as:

```text
messages.0.content.0.compaction.citations: Extra inputs are not permitted
```

In the Python SDK this can happen by accident. If you call `client.messages` and serialize blocks yourself, a plain `model_dump()` adds `citations: null` and `text: null`. Use `client.beta.messages`, or serialize with `to_dict()` or `model_dump(exclude_none=True)`.